**Does having Claude build spreadsheets and slide decks come out of a separate allowance, or is it free on top of my normal chats?**

Neither. Code execution and file creation, the feature that lets Claude run code in a sandboxed computing environment to produce Excel, PowerPoint, Word and PDF files, has no allowance of its own. It draws from the same usage limits that come with your Claude plan, and the feature is offered on Free, Pro, Max, Ultra, Team and Enterprise.

The cost per request is higher, though. Creating files uses more of your limit than a normal chat with Claude does, so an afternoon spent generating reports and presentations will eat into your plan's usage faster than an afternoon of ordinary questions and answers.